**Q: Where does `mcpdo` keep its list of servers, and which command adds a new one?**

The list is called the catalog, and by default it lives at `~/.mcp-inspector/mcp.json`. You can point `mcpdo` at a different catalog with the `--catalog` flag or the `MCP_CATALOG_PATH` variable. This works exactly as it does for the other MCP Inspector clients.

No command adds a server. `mcpdo`, the experimental client in `@modelcontextprotocol/inspector`, has no commands for editing the catalog, so you open the file and change it directly. Afterwards, `mcpdo servers/list` reads the entries from disk and shows what you can connect.